**Is it true that upgrading to Claude Sonnet 5.6 is just a model ID swap? A colleague insists nothing else in the request matters.**

Your colleague is skipping a step. On Claude Sonnet 5.6 (`claude-sonnet-5-6`), some request settings can come back as a 400 error. Three examples are forced tool use, where the request requires Claude to call a tool, prefill, where you supply the opening of Claude's reply, and sampling parameters. Those three are examples, so treat them as the start of your review and not the whole of it.

To have Claude survey the project before anything changes, use this prompt:

```text
/claude-api list what breaks moving to claude-sonnet-5-6. Don’t edit code.
```

Then check each request that your code builds for those settings.